After editing a skill (a markdown instruction file for Claude) in Anthropic's On-Call Kit, a team can check for regressions by re-running the kit's test fixture and diffing the result against its answer key. That fixture is a history of 48 incidents from a fictional team. It also serves as a 10-minute trial needing no connections or admin work, walking through mining, playbook drafting, sign-off gates and graded validation, with nothing to clean up afterward. To start it, clone the repo, open Claude Code there and paste the single instruction in `test-fixtures/RUNBOOK.md`.